A boutique hotel's review-reply tool already handles the Claude API's monthly spend cap separately. Now the developer wants special treatment for one more named failure, and a branch added at the bottom of the handler never runs.

Position is the problem. In the Claude API SDKs, each error code has its own class or constant named after the code, the way `enforced_spend_limit_reached` has `anthropic.EnforcedSpendLimitReachedError` in Python. The new code's branch belongs above every broader one, such as `anthropic.RateLimitError` for a 429 or `anthropic.APIStatusError` for all remaining error responses. Otherwise the broader branch can catch the error first.

Two places supply the name. The doc comment of the SDK method being called lists the class or constant for every code that method can return. `ErrorDetails` in the API reference holds the complete list of codes. Use the latest version of the SDK.